**`usage_report`, `cost_report`, `user_usage_report` and `user_cost_report`**

These four report endpoints belong to the Claude Enterprise Analytics API and sit under `/v1/organizations/analytics/`. They are legacy, and they remain supported. A Claude Enterprise organization that calls them can migrate to the Usage and Cost Analytics API, which is in beta and has two endpoints: `GET /v1/organizations/analytics/usage` for token and request counts, and `GET /v1/organizations/analytics/cost` for cost in USD.